# Style guide: editing Claude API prompts so that fewer tokens go in and come out

Tokens are the units that language models count, and response time on the Claude API depends on them in both directions. The fewer tokens Claude has to process in the prompt and generate in the answer, the faster the response. Cuts are worthwhile only while performance stays high. The rules below use a museum's exhibit-label tool as the running example.

**Rule 1: Delete repetition and unneeded detail.** A prompt that says three times that labels are for visitors can say it once.

**Rule 2: Keep what carries the intent.** Claude lacks context on your use case and might not make the inferences you expect when instructions are unclear.

- Too thin: "Label for this fossil."
- Concise and clear: "Write a wall label for this fossil, aimed at ten-year-old visitors."

**Rule 3: Ask for brevity outright.** When labels run long, tell Claude to be concise or to reduce its verbosity.

**Rule 4: State limits in sentences or paragraphs.** Because LLMs count tokens instead of words, an exact word count or a word limit is less effective.

- Weaker: "Use at most 40 words."
- Stronger: "Use three sentences."

**Rule 5: Treat `max_tokens` as a blunt tool.** This parameter sets a hard maximum on the generated response and prevents overly long output. A response that reaches the limit is cut off by the API, possibly partway through a sentence or a word, and might need post-processing. It usually fits multiple-choice or short-answer responses in which the answer comes right at the beginning, such as naming a fossil's geological period. For a prose label, rules 3 and 4 should do the shortening.

Expect some experimentation before prompt clarity, output quality and token count are in balance.